Priya manages 400 laptops for a logistics firm that is moving Claude Desktop from Amazon Bedrock to Claude Enterprise. Her manager wants a count of machines that are done, and she has been emailing staff to ask.

Claude Desktop 4.16336.0 and later writes a status file for each user, `history-import-status.json`, which a device-management script can read from the user's `Claude` data folder. An entry under `imports` has finished when its `state` is `complete` or `nothing_to_copy`. A computer has finished when it holds at least one entry for her organization ID and all such entries have finished.

Finished computers still need two things. Priya keeps the `importThirdPartyHistoryIntoOrgUUID` policy key deployed and keeps the Claude (third-party) data, the cloud provider app's data, even when `gaps` (steps that couldn't migrate everything) is empty. **Settings > Privacy > Import** depends on both.